**Two steps to put a named span around a Claude API call in C#**

Enclosing an Anthropic C# SDK call in a span named after your own operation takes a change at startup and a change at the call site. At startup, subscribe the OpenTelemetry tracer provider to your service's name as well as the SDK's. Around the call, here a beta `user.message` event carried in `parameters`, open the span with `StartActivity` on an `ActivitySource`.

```csharp
using var tracerProvider = Sdk.CreateTracerProviderBuilder()
    .AddSource("com.anthropic.sdk.csharp*")
    .AddSource("MyService")
    .AddConsoleExporter()
    .Build();

var source = new ActivitySource("MyService");
using (source.StartActivity("summarize_issues"))
{
    await client.Beta.Sessions.Events.Send(session.ID, parameters);
}
```